**Worked example: a bench scientist picks starting uses for AI**

Mira studies zebrafish development at the bench and has never used an AI tool. The Claude Academy course AI Fluency for Scientists (beta) is meant for people like her: working life scientists in bench, computational or clinical roles, with no AI experience required.

She is in the part of the course called "Lay the groundwork". Its premise is that before you give an AI your work, you plan how you will collaborate with it and which data you are comfortable sharing. By its end she should understand several approaches to collaboration and have rules for what she shares.

In the 5-minute lesson "Come up with starting use cases for AI", Mira answers three questions alone, with Claude still closed. What took too long last week was reformatting results tables. With more time she would reanalyze old imaging experiments. Interpreting phenotypes stays hers, because it needs her judgment and keeps her skills sharp.

She then starts a new chat at claude.ai and fills in the lesson's prompt:

```text
I'm a bench scientist and my work focuses on zebrafish development. I'm deciding what I want to use AI for. Here are my notes.

What takes too long: reformatting results tables
What I would do instead: reanalyze old imaging experiments
What I want to keep doing myself: interpreting phenotypes

Advise me on how AI can best help me in my work. Think ambitiously, and push my thinking forward.
```

The lesson's key takeaway has three parts: know which work you want AI to help with and which work you will keep, write it down, and update it as you learn more. Mira therefore records her division of work now and expects to revise it later.